Seeing your own digest on an `image` in a Claude Enterprise MCP tunnel's manifests is expected when you built that image on a verified one for a forward proxy. Every other `image` has to show a digest that you verified. The file to check is `rendered.yaml`, generated from the directory where `values.yaml` lives, using the verified chart version and digest in `helm template`:

```bash
helm template mcp-tunnel \
  oci://us-docker.pkg.dev/anthropic-public-registry/charts/tunnel:<chart-version>@<chart-digest> \
  -n mcp-tunnel \
  -f values.yaml > rendered.yaml
```